# Briefing: Questions a Contracts Team Asks About renewal-tracker

The renewal-tracker skill is one of the workflows in the commercial-legal plugin of Anthropic's claude-for-legal GitHub repository. It reports on cancel-by deadlines, the last dates on which notice can stop a contract from renewing.

**We have no register entries yet. Where do they come from?**
If the team's contract lifecycle management (CLM) system is connected and the renewal register is empty, the skill has Claude offer Mode 3. That mode scans the CLM for active agreements that have renewal dates and loads them in bulk.

**What does a plain run show?**
Typing `/commercial-legal:renewal-tracker` runs Mode 2, the default 90-day view. Deadlines 0–13 days out are red, those 14–44 days out are orange, and those 45–89 days out are yellow. Because the intervals are half-open, days 14, 45 and 90 each belong to a single band.

**Can we look further ahead, or behind?**
Adding `--days N` changes the window, as in `/commercial-legal:renewal-tracker --days 180`. Adding `--missed` switches to Mode 4, the list of deadlines that passed without a recorded cancellation.

**Our contracts are governed by several countries' laws. Does that affect the dates?**
It does, because a deadline that lands on a holiday is rolled back to the prior business day, and governing law decides which holidays count. England & Wales uses bank holidays, Singapore uses public holidays, and Canada uses federal plus provincial ones. US contracts use federal holidays, with the state's added when state law governs. German Feiertage differ by Bundesland, so Claude is instructed to ask which applies. When a non-US calendar can't be determined, Claude is to flag that US federal holidays are a placeholder requiring verification.